**Q: Connection test in Claude Desktop: "The SSH program your organization configured can't be used". We use the built-in SSH client. What's blocked?**

Look at `ssh-keygen`. On Windows or Linux, when Claude Desktop connects with its built-in SSH client, that message is how the connection test reports a device that blocks the `ssh-keygen` sitting beside the program named in `sshClientPath`. In an SSH remote session, the same cause appears as the card "Ask your IT team to fix the configured SSH program".

To fix it, select **View details** on the card and find the `ssh-keygen:` line. That line identifies the program that needs permission, so allow it to run on the device. This particular cause applies to Windows and Linux with the built-in client.